Fatima administers her organization's Claude Platform setup. One morning the developers tell her that retrieving stored files has started failing with status 400, and their logs show a string beginning with `cmek_key`. She wants a runbook entry that names the exact values to watch for.

The failing call is Download File in the beta Files API of the Claude API, `GET /v1/files/{file_id}/content`. It can return two error codes with that prefix: `cmek_key_disabled` and `cmek_key_network_blocked`. Both carry HTTP status 400, so the status will not separate them. The distinguishing value appears in the response body under `error.details.error_code`.

For the runbook, Fatima should ask developers to paste that full value and to match on both strings exactly. Other 400 codes from this endpoint, such as `file_not_downloadable`, belong in their own entries.